**Telemetry attribute length limit**

**Telemetry attribute length limit** is one of the OTLP fields on the Enterprise Admin Console's **Telemetry & updates** page under **Desktop 3P**. In Claude Code 2.1.339 and later, it sets the content length limit for OpenTelemetry data and replaces a limit that the developer or the computer sets. While the field is set, prompts, `tool_parameters`, and tool errors have no length limit, even if the computer sets one. Earlier versions of Claude Code ignore the field.